**Using AWS credentials to read a Claude file's metadata**

A team working with AWS credentials retrieves a file's metadata by signing the request with SigV4. The region appears twice, once in the hostname and once in the signing string. The session token travels in `x-amz-security-token`, and the workspace is named in `anthropic-workspace-id`:

```bash
curl https://aws-external-anthropic.$AWS_REGION.api.aws/v1/files/$FILE_ID \
    -H 'anthropic-version: 2026-10-21' \
    --aws-sigv4 "aws:amz:$AWS_REGION:aws-external-anthropic" \
    --user "$AWS_ACCESS_KEY_ID:$AWS_SECRET_ACCESS_KEY" \
    -H "x-amz-security-token: $AWS_SESSION_TOKEN" \
    -H "anthropic-workspace-id: $ANTHROPIC_AWS_WORKSPACE_ID"
```

This is the Claude Platform on AWS form of Get File Metadata, a beta files endpoint.